Short answers from Nadia's math-tutoring app come back with surprisingly high output token counts. She suspects that reasoning she never sees in full accounts for the gap, and she would like a number rather than a hunch.

The beta Messages API (`POST /v1/messages`) returns `usage.output_tokens_details`, a breakdown of output tokens by category that can be null. It is a read-only decomposition meant for observability. It can show, for example, how many of the billed output tokens were spent on internal reasoning that may have been summarized before being returned to her.

The breakdown does not change what is charged. `usage.output_tokens` remains the inclusive, authoritative total used for billing, so the tokens in the details object are already counted there and adding the two would double-count. Nadia keeps `output_tokens` for her cost report and logs `output_tokens_details` beside it to explain the total.